`nullable` comes from OpenAPI, not JSON Schema, and the Claude API returns a 400 error naming it when it appears in a structured outputs schema. Replace it with a type list that includes `null`:

```json
{ "type": ["string", "null"] }
```

A schema that has `enum`, `const`, or `allOf` needs a different form. Make it one branch of an `anyOf`, with `{"type": "null"}` as the other branch:

```json
{ "anyOf": [{ "const": "archived" }, { "type": "null" }] }
```

Some rules and limits differ on Claude 5.5 and earlier models.